**Did the script make that call?**

A developer runs a property listings assistant and sees dozens of calls to its listing lookup tool in the logs. She wants to know which ones came from a script that Claude wrote, and she has been guessing from how closely the timestamps cluster.

Guessing is unnecessary. With programmatic tool calling on the Claude API, where Claude calls tools from Python inside a code execution container (tool version `code_execution_20260120` or later), the `caller` field is what confirms that a call was programmatic. When debugging, she should inspect `caller` and record it in her logs.

The distinction affects her reply as well. While programmatic calls are pending, the response message must hold only `tool_result` blocks. Replies to regular client-side tool calls may include text after the results.